# Code review: a shell script that denies increase requests quietly

The script under review is meant to deny a pending spend limit increase request through the Claude API without an email going to the requester, because the team replies to requesters in its own chat.

```bash
curl https://api.anthropic.com/v1/organizations/spend_limit_increase_requests/$SPEND_LIMIT_INCREASE_REQUEST_ID/deny \
    -H 'Content-Type: application/json' \
    -H 'anthropic-version: 2026-10-21' \
    -H "Authorization: Bearer $ANTHROPIC_API_KEY" \
    -d '{}'
echo "denied"
```

**URL: correct.** Deny Spend Limit Increase Request is a POST to `/v1/organizations/spend_limit_increase_requests/{spend_limit_increase_request_id}/deny`, and the shell variable supplies the request's string ID.

**Headers: correct.** The key travels as a bearer token in `Authorization`. The `anthropic-version` header could be dropped, as it is optional on this endpoint, but keeping `2026-10-21` is valid.

**Body: must change.** With `{}`, Anthropic emails the requester about the denial. The endpoint's single body parameter, the optional boolean `suppress_notification`, stops that email. Replace the last curl argument with:

```bash
    -d '{"suppress_notification": true}'
```

**Error handling: must change.** The script prints "denied" whatever comes back. Besides the general HTTP errors, this endpoint can fail with HTTP 403 and the code `sandbox_egress_restricted`. That code is the value of `error.details.error_code` in the response body, so the script should log that field on failure.

**Logging: suggestion.** On success, record `created_at` and `resolved_at` from the returned `SpendLimitIncreaseRequest` object. The first is always a date-time string, while the second is a date-time string or `null`. The `resolution` field, which describes how the request was resolved, is `null` while a request is pending, so any parser shared with pending requests has to allow for that.